**What should come first when I write up a preserved-thinking migration?**

*I've measured where our Claude API harness invalidates thinking blocks. How do I open the report?*

Preserved thinking ties each `thinking` block to the conversation that produced it, so editing earlier turns invalidates later reasoning on models such as Claude Fable 5.1. Open the report with your assumptions: scope, traffic classes, platform and model, enforcement status, and the quality bar.

Follow with the baseline, which has three measurements: the share of conversations with a break, the first-break turn as a median and a range, and the replayed-thinking coverage of your test slice, meaning how much of the slice actually sent earlier thinking back. Count conversations, because one stale block fails again on every later request that replays it.